After a drone-surveying company began maintaining its plugins in a Git repository, its onboarding bot stopped announcing new arrivals. Removed plugins also went unannounced.

The bot reads the Compliance API Activity Feed of a Claude Enterprise organization, and that feed reports Git synchronization differently from uploads made through the Plugins API or in claude.ai. There are three differences:

- A plugin created by a synchronization emits only `claude_plugin_version_created`. No `claude_plugin_created` event accompanies it.
- Versions stored by a synchronization are attributed to a `system_actor`.
- A plugin removed by a synchronization emits no per-plugin event.

For arrivals, the bot can treat a `claude_plugin_version_created` event with an unfamiliar plugin ID as a possible new plugin. For removals, it has to re-list the full inventory periodically with `GET /v1/organizations/plugins` and note which plugins are absent.